**Decision guide: which Clio plugin capability fits the task**

The Clio plugin for Claude offers several ways into legal material. The questions below point to the one that matches a given need.

**Is the plugin available for this work?** Settle this first. The plugin requires Clio Work, and both the features and the jurisdictions that a user gets depend on that user's plan.

**Is the question about what the law says?** Use Clio Library. The plugin searches its case law, legislation and commentary, and it opens the full text of any decision or statute.

**Is the question about what has happened in a case?** Use docket analysis. It lets a user review filings in US cases, both federal and state, and build a procedural timeline.

**Is the question about how a judge or opposing counsel tends to act?** Docket analysis covers this too, by showing how a judge or opposing counsel has handled similar matters.

**Is one list of questions to be put to many documents?** Use document review at scale. The plugin asks the same questions across a set of contracts or filings and returns a review table, which has one row per document and one column per question.

Filings appear under two of these headings. Docket analysis suits following the course of a case, while review at scale suits comparing answers to identical questions across a set of filings.